**Diffing the two curl calls in a Claude tool exchange before I script them. Apart from the conversation, does anything else get swapped out on the call that delivers the result?**

Nothing else. In Anthropic's cURL tool-use example for the Claude Messages API, the second request repeats `"model": "claude-opus-5-6"`, `"max_tokens": 16000` and the complete `tools` definition, with the `get_weather` name, description and `input_schema` exactly as in the first request.

The one field that differs is `messages`. After the original user question it gains two turns: the assistant turn containing Claude's `tool_use` block (the call), and a user turn containing your `tool_result` block (the output). In a script, that lets you build `model`, `max_tokens` and `tools` once, send them on both calls, and append the two new turns to `messages`.